The material-contract-schedule skill in Anthropic's claude-for-legal corporate-legal plugin loads three inputs. The purchase agreement draft supplies the definition of "Material Contract" and the schedule format. The file `~/.claude/plugins/config/claude-for-legal/corporate-legal/CLAUDE.md` supplies materiality thresholds. The diligence-issue-extraction skill supplies contract-level diligence findings. The thresholds in CLAUDE.md may differ from the definition in the agreement, and in that case the skill tells Claude to use the agreement's.